A university IT technician is writing his first chatbot for Zoom Team Chat, one that announces planned maintenance. He has a headline ("Library Wi-Fi outage"), a smaller line with the date, and a paragraph of detail, and he cannot tell where each piece belongs in the JSON that the bot sends.

The Zoom Chatbot API formats messages as message cards, a card-like JSON structure. According to the team-chat skill in the Zoom plugin for Claude (in the anthropics/knowledge-work-plugins repository), a card has two parts under `content`. The first, `content.head`, holds a title and an optional subhead. The second, `content.body`, is an array of blocks.

His headline becomes the title in `content.head`, and the date line can be the subhead, which he may also leave out. The paragraph of detail goes into the `content.body` array as a `message` block, the block type meant for text.